Detailed beta tracing in Claude Code can redirect logs and traces away from the configured exporters and toward a single OTLP/HTTP endpoint. Two environment variables work together for this: `ENABLE_BETA_TRACING_DETAILED=1`, and `BETA_TRACING_ENDPOINT` for the address. Where the address is defined matters. A value placed in project or local settings has no effect, while the shell, user settings and managed settings all work.